**A conversation about rotating credentials on a Claude Enterprise MCP tunnel**

*Dana is an Owner of the organization in claude.ai. Marco runs one of the tunnel's two installs.*

**Marco:** The connect token my install uses expires in three weeks. Did you see a warning?

**Dana:** Nothing. I opened the tunnel's page from **Organization settings > Tunnels**, at https://claude.ai/admin-settings/tunnels, and there is no warning on it.

**Marco:** That fits. The warning comes 30 days before the last valid connect token or certificate authority (CA) expires. The other install's token outlasts mine, so the page stays quiet.

**Dana:** Would it have told us about a server certificate?

**Marco:** Never. And if we used the **Your own CA** option, the warning would come too late for the CA. We need our own reminders.

**Dana:** I can see **Revoke** in the three-dot menu next to each token and each CA. Shall I revoke yours now?

**Marco:** Please wait. One tunnel can hold several connect tokens and several CAs, so the order is to deploy the new credential first and have an Owner revoke the old one afterward.

**Dana:** If I'm away, who does the revoking?

**Marco:** Another Owner or the Primary Owner.

**Dana:** And suppose the token had leaked instead of just getting old?

**Marco:** Then this routine replacement would not be our starting point. Responding to a leak comes ahead of every other maintenance task, and that holds even for a research preview tunnel.